**First time with paginated APIs. After `batches().list()` in Java, how do I tell whether there's more and fetch it myself?**

Three methods on the page object cover it in the Anthropic Java SDK. `items()` gives the results on the current page, `hasNextPage()` tells you whether another page exists, and `nextPage()` retrieves it. Put together for message batches:

```java
import com.anthropic.models.messages.batches.BatchListPage;
import com.anthropic.models.messages.batches.MessageBatch;

BatchListPage page = client.messages().batches().list();
while (true) {
    for (MessageBatch batch : page.items()) {
        IO.println(batch);
    }

    if (!page.hasNextPage()) {
        break;
    }

    page = page.nextPage();
}
```

The loop exits as soon as `hasNextPage()` returns false. If you'd rather not manage pages at all, `autoPager()` does the fetching for you.